**If I drop a Google Doc link into Slack, will Claude be able to open it?**

It depends on two conditions, and either one is enough. Claude Tag (Claude working in your Slack workspace) can read a pasted link, such as a Google Doc or a webpage, if your admin allowed that site for the channel you're in. For a file that sits behind your own login, it can read the link if you've allowed Claude to use your connectors, meaning your own claude.ai connectors. When neither condition is met, Claude tells you that it can't reach the link.